"Always ask" is a connector permission level for Claude Enterprise custom roles. Every tool stays available, members confirm each call, and "Always allow" is removed from their personal approval menu for those tools. The level adds no confirmation in Claude Code sessions in Claude Desktop that run locally or over SSH. There, unless the organization-wide tool policy is also "Always ask," Claude Code's own permission mode and saved rules decide, so a tool can run without asking.